Nothing comes back when the maintainer of a film-subtitle translator searches the Claude API C# SDK for two fields seen in the API's JSON, and she starts to suspect an incomplete package. She ran:

```
strings ~/.nuget/packages/anthropic/*/lib/*/Anthropic.dll | grep -i stop_reason
```

The empty result is expected. Wire fields, the snake_case names used in the request and response format, are stored differently inside `Anthropic.dll`, so `strings` does not surface `stop_reason` or `output_tokens`. Probing further for those spellings is wasted effort.

In C#, each property is the PascalCase equivalent of its wire field. `stop_reason` becomes `StopReason` and `output_tokens` becomes `OutputTokens`, reached through the response object:

```csharp
Console.WriteLine(response.StopReason);
Console.WriteLine(response.Usage.OutputTokens);
```

She can write these lines directly and let the build confirm them. A mistaken member name would show up as a `CS1061` compiler error.